**What varies and what stays fixed across self-hosted worker patterns**

Deploying self-hosted workers for Claude Managed Agents involves two architectural choices. A worker claims work either as an always-on poller or as a webhook-triggered handler, and each session runs either in the worker's process or in a fresh sandbox of its own. These choices affect your infrastructure, while the beta status and the data handling terms stay the same.

**These properties vary with the pattern:**

- An always-on worker makes only outbound HTTPS requests, whereas a webhook-triggered worker needs an endpoint that Anthropic can reach.
- In-process sessions share one working directory, whereas a sandbox per session provides a fresh filesystem.
- The `ant` CLI cannot be webhook-triggered, whereas the Python, TypeScript and Go SDKs can.

**These properties are the same in every pattern:**

- *Release status.* Prebuilt workers are in beta on every model, on the Claude API and on Claude Platform on AWS.
- *HIPAA.* Managed Agents is "Not eligible", and the status reaches all of its sub-features, prebuilt self-hosted workers included.
- *Zero data retention (ZDR).* Eligibility requires self-hosted Managed Agents together with Legacy ZDR. Every pattern above is self-hosted, which meets one of the two conditions. Without Legacy ZDR, a self-hosted deployment is not listed as eligible.
- *Transcripts.* A session is a stateful resource, so its transcript remains until you delete it.

The sandbox-per-session pattern deserves a closer look on the last point. Its benefits are isolation measures such as a fresh filesystem, resource limits or per-session network controls. The session's transcript follows the same rule as in any other pattern, and removing it is an action that you take.